A translator has had 20 test prompts drafted for her glossary skill and would like to look them over before any testing starts. In Anthropic's skill-creator skill (claude-plugins-official on GitHub), Step 2 of description optimization has Claude present this eval set for review through an HTML template.

Claude reads `assets/eval_review.html` and replaces three placeholders. `__EVAL_DATA_PLACEHOLDER__` becomes the JSON array of eval items, with no quotes around it, because it is a JavaScript variable assignment. `__SKILL_NAME_PLACEHOLDER__` becomes the skill's name, and `__SKILL_DESCRIPTION_PLACEHOLDER__` becomes its current description. Claude writes the filled file to a temp path such as `/tmp/eval_review_<skill-name>.html` and opens it:

```bash
open /tmp/eval_review_<skill-name>.html
```

The translator then sees the queries on the page and can sign off on them or change them.